**Q: I'm in-house. My understanding is that policy-diff won't bother asking me which matter I'm working on. Right?**

Right, as long as your configuration keeps the default. The policy-diff skill in Anthropic's regulatory-legal plugin tells Claude to check the `## Matter workspaces` heading in the practice-level CLAUDE.md. If `Enabled` is `✗`, which is the default for in-house users, the skill uses practice-level context and the matter machinery stays invisible. Things change if workspaces are enabled and no matter is active. In that case Claude is told to ask which matter the work is for, and the user can either run `/regulatory-legal:matter-workspace switch <slug>` or say `practice-level`.